# Briefing: What Claude for Manufacturing Skills Tell the Person After a Save

The Claude for Manufacturing plugin keeps a plant's setup, rates and open work on three private artifact pages. Its rules file, `shared/replies.md`, controls what a skill reports about those saves and what the person is left looking at.

**Claims of success must be confirmed.** A skill may say "saved to your Open work page" only when the `saved` command of `plant_setup.py` returned `ok: true` in the same run, for example *"Saved the sourcing tracker to your Open work page."* Otherwise the block, and the form, are printed in the reply, marked *Not saved to your Open work page: [reason]*. A publish refused because a newer version exists is retried by re-reading, running `install`, repeating only this run's `put` and publishing again, never by forcing; two refusals end the attempt.

**First saves of setup and rates quote the script.** After rendering, publishing and reading the file back, the skill gives the `saved` line word for word.

**Limited lifetimes are disclosed.** When a person answers "yes, folder only", the pages are skipped, and in Cowork the skill says the files last only for this task. Without artifact tools, or after a refused call, open-work blocks go to `CLAUDE.local.md` at the workspace root (Claude Code) and files to `plant-setup/open-work/`, and the skill says once that they last only as long as that folder. Adding `CLAUDE.local.md` to `.gitignore` is reported as well.

**The result is what opens.** Because the artifact published last is the one shown, a memory page is saved before the skill's dashboard, register or report page. When that order is impossible, as on a first run that needs the result's URL for `## Dashboards`, the skill opens the result (`Artifact` action `open`) and ends with its link. It ends on a memory page only when saving it was the whole request.